**We manage everything as code. Is a console wizard the only way to register an Amazon EKS workload with Anthropic for Workload Identity Federation?**

No, you have two options. Workload Identity Federation (WIF) lets a pod authenticate to the Claude API by exchanging its projected Kubernetes token. It needs three Anthropic-side resources: a federation issuer, a service account and a federation rule. You can send the values for those resources to the Admin API.

The interactive route is in the Claude Console. Open the Workload identity page at `platform.claude.com/keys/workload-identity`, click **Connect workload**, and pick the **AWS** tile. The wizard then registers the issuer, creates the service account and creates the rule for you. The values are identical whether you type them into the wizard or submit them through the Admin API.